A brewery chain's developer has already built and tested two agents, a recipe-cost analyst and a label proofreader. For a large seasonal review that involves many agents, she wonders whether those two can take part or whether new ones always get invented.

A dynamic workflow in Claude Managed Agents (beta) can get its agents either way. The workflow is a program that the session's agent writes to run many agents and combine their results. It can define agents itself, or pick them from a list that the developer gives.

Her two agents belong in the list, `workflows.predefined_agents`, where an entry can take the form `{"type": "agent", "id": agent.id}`. Agents that the workflow defines are called inline agents, and `workflows.inline_agents` turns them on or off. Once the server starts the run, she follows it by its phases. These settings belong to the `multiagent_20261001` type, which is unavailable on Amazon Bedrock.